**Briefing: Claude Duet leaves research preview**

**What happened.** On December 10, 2026, Anthropic announced that Claude Duet was out of research preview. The waitlist was gone, and the app was available in more than 150 countries.

**Who could use it.** Pro, Max, Ultra, and Team subscribers could use it on iOS, Android, Mac, and the web. The exceptions were the EEA, the UK, and Switzerland, where Anthropic said it was working to add support. Enterprise plans could request private beta access through their account team or the contact sales form.

**What it is.** Claude Duet is a proactive agent for work that comes as a standalone app. It checks connected tools such as email and calendar throughout the day and picks up tasks without waiting to be asked. It can tee up drafts in the user's apps, and the user stays in control of what gets sent.

**The model.** Claude Opus 5.5 is the default. Anthropic described it at the time as holding context well over long, complex projects and as its strongest daily driver for knowledge work and computer use.

**What the preview changed.** The preview began with startups, founders, and small businesses, then expanded to more users and countries. According to Anthropic, the lessons shaped the release in four ways: Claude Duet finishes more of the work, interrupts less often, integrates more deeply with other Claude products, and shows more of what it is doing.

**A customer's view.** Curtis Salinas, Head of Business Technology at Harvey, called it "the closest thing I've had to a chief of staff who never clocks out." For him the real change was coverage, more than the time saved.